**What "tasks" means in Claude Desktop 19.28495.0 or later**

A Claude for Government member on Claude Desktop 19.28495.0 or later sees the word "tasks" for longer jobs that Claude works through independently. An administrator looking for the matching control on the **Config** page should look for the term Cowork, which that page and the Claude for Government documentation use for it. The related setting is **Cowork in Claude Desktop**.